plan-payroll, the skill in Anthropic's Small Business plugin that forecasts cash and prepares a payroll run, accepts two arguments:

- `--horizon` sets the forecast window in days. The allowed values are 30, 60 and 90, and the default is `30`.
- `--payroll-date` is optional and gives the date payroll runs. When it is omitted, the skill uses the next scheduled pay date.